**Why sharing a Claude plugin can send an organization invitation**

An invitation to join an organization can be the first thing a person receives when someone tries to give them a Claude plugin. It is triggered when a member on a Team or Enterprise plan types the email address of a person who isn't yet a member, and it depends on the organization allowing members to send invitations. The invitation comes first because membership in the sharer's organization is what the plugin's **Share** feature requires.